**`Its agent definition was not restored` (Claude Code agent teams)**

This Claude Code notice concerns a teammate in an agent team, where a lead session works with teammates. It appears after Claude messages a teammate that had stopped. Claude Code brings the teammate back but doesn't re-apply the subagent definition that the teammate was originally spawned from. The notice comes right after the resume report in the tool result of the agent that sent the message, and it states the reason the definition was left off. One such reason is that the definition file came from a folder with no saved trust.